# Code review: a Python summarizer for Compliance API setting changes

The function under review takes one `ClaudeOrganizationSettingsUpdated` activity from the Compliance API feed (`GET /v1/compliance/activities`). The activity's `updates` array holds an entry per changed organization setting, each with a `type` and optional, nullable `current_value` and `previous_value` fields.

```python
def summarize(activity):
    for update in activity["updates"]:
        before = bool(update.get("previous_value"))
        after = bool(update.get("current_value"))
        if before != after:
            print(update.get("type"), "on" if after else "off")
```

**Edits to instructions disappear.** For `organization_instructions`, the standing instructions for Claude that apply to all members, the values show only whether instructions were saved, never their text. An edit arrives as true then true, which `before != after` discards.

**Strings are flattened.** `claude_data_certified_queries_plugin_id` carries the tagged ID of the plugin holding the organization's Claude Data certified queries. Switching plugins gives two truthy strings and prints nothing. Null afterward means the choice was cleared, and null beforehand means that no plugin was chosen or its ID was not recorded.

**Null becomes "off".** `computer_access_enabled` tracks "Computer access", under which members whose role allows it may let Claude reach their own computer's files, apps, and browser from scheduled tasks, Claude on the web, or Claude for iOS and Android. Null in either field means the organization's default applies: the saved value was cleared (`current_value`) or none existed (`previous_value`).

```python
INSTRUCTIONS = {
    (False, True): "added",
    (True, True): "edited",
    (True, False): "cleared",
}

def describe(update):
    kind = update.get("type")
    before, after = update.get("previous_value"), update.get("current_value")
    if kind == "organization_instructions":
        return INSTRUCTIONS.get((before, after), "changed")
    if kind == "claude_data_certified_queries_plugin_id":
        return "choice cleared" if after is None else f"plugin {after}"
    if kind == "computer_access_enabled" and after is None:
        return "organization default applies again"
    return f"{before} -> {after}"
```